Context window and payload size are separate limits on a Claude request to Amazon Bedrock's `bedrock-runtime` endpoint. The first is counted in tokens and depends on the model: 1M tokens for Claude 4.6 and later, and 200k tokens for Claude Opus 4.5, Claude Opus 4.1, Claude Sonnet 4.5 and Claude Haiku 4.5. The second is counted in bytes, with Bedrock capping request payloads at 20 MB. Large documents or many images might reach the 20 MB cap before the token limit.